A school district researcher must choose how to break down attendance figures for a report and is torn between grouping by student ID, by school or by grade. The `/explore-data` skill in the data plugin of anthropics/knowledge-work-plugins makes recommendations based on the column profile. The best dimension columns for slicing data are categorical columns with reasonable cardinality, meaning 3-50 distinct values. Key metric columns are numeric columns with meaningful distributions. The skill also recommends time columns suitable for trend analysis, natural groupings or hierarchies apparent in the data, and potential join keys to other tables, such as ID columns and foreign keys. With 30 schools and 13 grades, both of his categories fall in the 3-50 range, while a student ID with thousands of values suits a join key instead.